When a hobbyist's amplifier schematic got tricky, a circuit-design helper raised the effort level on one message, and later turns used that level. That message has since been folded into a summary, and the developer assumes the level still holds.

It does not. On-demand compaction on the Claude API (beta `compact-2026-09-04`) replaces earlier messages with a `compaction` block, and a per-message effort level set inside those summarized messages isn't carried over. Until a later message sets a level, turns run at the request's top-level `output_config.effort`, or at the model's default if the request sets none.

The helper has two ways to keep the level it wants after adopting the block. It can set `output_config.effort` at the top level of the request, or it can set the level again on a later message.